A real-estate listing tool written in C# asks Claude for a property blurb and gets a response object back. The developer wants just the wording to paste into the listing, but the result is not a plain string.

In the Anthropic C# SDK, the message returned by `client.Messages.Create` carries its output in `message.Content`, a collection of content blocks. The way to reach the text is to loop over those blocks and call `TryPickText` on each one. When a block is a text block, the `if` branch runs with `textBlock` filled in, and its `Text` property holds the words.

```csharp
var message = await client.Messages.Create(parameters);

foreach (var block in message.Content)
{
    if (block.TryPickText(out var textBlock))
    {
        Console.WriteLine(textBlock.Text);
    }
}
```

Here `client` is an `AnthropicClient` and `parameters` is the `MessageCreateParams` for the blurb. The listing tool can store `textBlock.Text` in place of printing it.